A brand designer has been asked to write a rubric for grading AI-generated layouts and isn't sure which qualities to list. Mutiny, a startup that generates branded pitch decks and business cases with Claude, settled on a specific set for its internal creative evaluation. The team scored outputs across multiple axes: brand alignment, typography, color usage, imagery, layout, and whether the output avoided common design tropes. In that evaluation, screenshots of the output went to a different large language model for judging. According to Anthropic's case study of Mutiny, the company uses vision capabilities to objectively measure brand quality across those axes. The scoring was not a one-time selection step, since Mutiny still relies on the process as it iterates on the product.